A scheduled task in Claude Cowork makes the metrics narrative repeat every week. The user either asks Claude to set one up or opens Scheduled in the sidebar. This example runs the `/metrics-review` skill from the Product Management plugin each Monday morning:

```
Set up a scheduled task for every Monday at 7am: run /metrics-review for the prior week, write the narrative and charts to Product/metrics/<week>, and flag anything that moved more than 10% week over week.
```